**My host loaded a skill from an MCP server. Can I throw away the skill's metadata once the instructions are in the prompt?**

Not yet. Under the MCP Skills extension (`io.modelcontextprotocol/skills`), a host that is acting on a skill retains the skill entry it used to load that skill. The entry is the record returned by `skills/list` or `skills/get`, and it carries the skill's frontmatter and file manifest.

The retention period lasts at least until the skill's `SKILL.md` leaves model context. That is a minimum, so having placed the instructions in context does not end it. While the skill is active, the model can still ask for supporting files, and the host resolves and verifies those reads against the manifest in the retained entry.